**Why is Claude leaving out required tool parameters?**

*Still prototyping here. Every so often Claude calls my tool without a parameter that it needs. I was about to write a pile of patch-up code, but is there a more basic fix?*

Look at your tool definitions first. On the Claude API, an invalid tool call, such as one missing required parameters, usually means that Claude wasn't given enough information to use the tool properly. While you're in development, the best move is to write more detailed `description` values in the tool definitions and then send the request again. For a weather tool whose `location` input goes missing, for instance, expand the description to explain what that input is and what it should contain.